Leaving `temperature`, `top_p`, and `top_k` out of a Claude API request is the step to take when calling Claude Haiku 4.5, Claude Sonnet 4.5, Claude Sonnet 4.6, Claude Opus 4.5, Claude Opus 4.6, or Claude Opus 3 (model access on request) and the reply must be marked as AI-generated. Those six models are the ones covered by the sampling guidance for Anthropic's text watermark, the mark carried by text from supported Claude models.